A newsroom's headline-suggestion service shares a Kubernetes cluster with many other apps. The developer has registered the cluster with Anthropic and now has to say which workload may call the Claude API, and as which identity.

A federation rule in Workload Identity Federation (WIF) on Claude Platform does this. It matches the Kubernetes service account's `sub` claim and the audience set on the projected token, and targets an Anthropic service account:

```json
{
  "name": "onprem-inference",
  "issuer_id": "fdis_...",
  "match": {
    "subject_prefix": "system:serviceaccount:inference:inference-worker",
    "audience": "https://api.anthropic.com"
  },
  "target": {
    "type": "service_account",
    "service_account_id": "svac_..."
  },
  "workspace_id": "wrkspc_...",
  "oauth_scope": "workspace:developer",
  "token_lifetime_seconds": 3600
}
```

This example matches the service account `inference-worker` in the namespace `inference`. He can enter the values in the Claude Console wizard or send them to the Admin API. The rule's `fdrl_...` ID then goes in the pod's `ANTHROPIC_FEDERATION_RULE_ID` environment variable.